The Roam Research connector is an integration listed in the Claude marketplace on claude.com. It lets Claude work directly with the Roam graphs that a user selects, reading their contents, searching them and writing to them. Roam Research itself is a note-taking tool that is outliner-based and networked. The listing summarizes the connector in one line: "Let Claude read, search, and write in your Roam graphs".